**Q: My very first request to Claude carried a long prompt, yet usage says `input_tokens` is almost nothing. Did the API drop my content?**

Nothing was dropped. The tokens are counted in a different field. With prompt caching in the Messages API, `input_tokens` counts only what comes after the final cache breakpoint. If you use four `cache_control` breakpoints (tools, instructions, RAG documents, conversation) and the last one sits on the final user message, almost nothing follows it, so `input_tokens` is near 0.

On that first request, your prompt appears under `cache_creation_input_tokens`, which covers all cached segments: tools + instructions + RAG documents + conversation history. `cache_read_input_tokens` is 0 because there are no cache hits yet. In the Python SDK, `print(response.usage.model_dump_json())` shows these fields.